Re-baselining is one of the last steps in a move from Claude Mythos 5 to Claude Mythos 5.2 (`claude-mythos-5-2`). It means measuring cost and latency again on the new model and recording those numbers as the reference. Run the effort sweep again too, comparing results across effort levels. A review belongs alongside the measurements: check the system prompts, skills and other instructions that were written for earlier models and are being carried over.